**Odd thing after loading last week's backup into self-hosted Claude Managed Agents: an agent that I archived on Tuesday is active again. Did the restore go wrong?**

The restore worked as designed. Replacing the database puts agents, environments, vault credentials, and sessions back in the state that they had in the backup. If your archive action came after the backup, the restored database has no record of it.

Nothing replays those later edits for you. Connect your client to the restored server while the sandboxes are still stopped, then repeat each change by hand, starting with archiving that agent again. Go through environments and vault credentials in the same way, since later changes to them were rolled back too.